Your client has no thread cleanup to do after a workflow run, the execution of an agent-written program, in Claude Managed Agents (beta). By the time the run ends, the server has archived all of its threads, and some may have gone earlier because they returned their result or the run was finished with them. Any that were running or waiting on your client at that moment were stopped before being archived. They don't disappear when you list the session's threads: each shows up with the status `terminated`.